**Q: I just upgraded to Max. Is Claude Fable an add-on I pay for separately, or does it come with the subscription?**

It comes with it. On Max plans, Ultra plans, premium seats on Team plans, and premium seats on legacy seat-based Enterprise plans, Claude Fable 5.2, Fable 5.1, and Fable 5 are a standard part of the plan. Up to 50% of your weekly usage limits can go to Fable models at no extra cost.

That usage is taken from the plan's regular weekly limits, and Fable models consume those limits faster than other Claude models do. Expect your weekly allowance to drop more quickly while you work with Fable.